**A dozen of our Slack channels say Claude is disabled, and none of them has its own setting. Do I have to fix them one by one?**

Not if they inherit the switch from the **Slack** page in Claude Tag's admin settings. An Owner or a Claude Tag admin can open `claude.ai/admin-settings/claude-tag`, go to the **Channels** tab under **Claude's access**, select the **Slack** row, and turn on **Respond in all channels** at the top of its **General** tab. Be aware of the reach: Claude comes back on in every channel that inherits the switch from the **Slack** page, including ones you weren't thinking about. To restore a single channel, select it and turn on **Enable Claude Tag in this channel** on its **General** tab instead.